**Reading organization analytics from TypeScript**

To read an organization's activity, usage or cost data with the Anthropic TypeScript SDK, a developer only ever calls a `list` method. Every analytics endpoint is a GET under `/v1/organizations/analytics/`, every result type ends in `PageCursor`, and no analytics sub-resource offers create, update or delete. These calls are in beta, so they sit below `client.beta`, and the namespace that holds them all is `client.beta.organization.analytics`.

```ts
// client: the SDK client; params: the request parameters
client.beta.organization.analytics.users.list({ ...params })
// -> BetaAnalyticsUserActivitiesPageCursor
```